**Launching Claude versus enabling people to use it**

*IT can switch Claude on and email everyone Monday. People will figure it out by playing around, won't they?*

That plan runs into two known pitfalls. The first is mistaking launch for enablement. Flipping the switch and sending an email isn't a rollout; treat bringing Claude to your organization as a program that requires change management.

The second is first-impression failure: people left to experiment without guidance tend to come away underwhelmed. To prevent it, curate starter use cases for each role and have champions, the power users who drive adoption among their peers, lead the first sessions.